**Rampify writes title tags and meta descriptions, but I assume structured data is still on me?**

Structured data is covered too. In Claude, the Rampify plugin generates title tags, meta descriptions and JSON-LD schema, which is structured data markup for a page. According to Rampify's marketplace listing, this output is validated against length and keyword rules. Separately, Rampify can audit a page's content against its target keywords, so you can check the body of a page as well as generating its metadata. The listing's tools include `generate_meta` and `generate_schema`.